**Half our team is on VS Code and the rest use JetBrains. Bito has editor extensions for both, correct?**

Correct. Bito offers IDE extensions, meaning add-ons for integrated development environments, that bring Claude's capabilities into popular environments such as VS Code and JetBrains. Anthropic's case study on Bito says the purpose is to make AI assistance available where developers need it without disrupting established workflows. The extensions are one of three Claude-based tools the case study lists for Bito, alongside the AI Code Review Agent and the Bito Wingman coding agent.